**`type`, `path` and `reason`: reading one entry**

An `input_transformations` entry, returned by the Claude API under the beta header `thinking-binding-controls-2026-08-01`, has three fields. `type` says what happened to a thinking block, `path` says where the block is, and `reason` says why:

```json
{
  "type": "thinking_dropped",
  "path": "messages.1.content.0",
  "reason": "prefix_binding_mismatch"
}
```

`path` always matches the block's place in the request as you sent it. The position quoted in the 400 error "The block is bound to a different conversation" carries no such guarantee.